**Q: `bump-plugin-shas` already verifies owners. Why does claude-plugins-community need owner-liveness-sweep on top of that?**

The two checks differ in scope. In anthropics/claude-plugins-community, `bump-plugin-shas` is the action that discovers stale external SHAs and opens a PR to update them, and it contains the per-bump companion to the sweep: it verifies each entry it is about to bump. Entries that aren't being bumped fall outside that check.

`owner-liveness-sweep` covers the whole corpus of the marketplace's external github.com entries, including everything that is not being bumped. That wider coverage lets it catch drift, such as a vanished owner or a moved repository, that a per-bump gate never sees.